To give standard users prompt-free Claude Desktop updates on Macs where the app came from an earlier `.pkg` or the `.dmg`, an administrator of a third-party (3P) deployment checks, waits and then installs. The check is an unfollowed `GET` request to `https://claude.ai/api/desktop/darwin/universal/pkg/latest/redirect`, whose `Location` header shows the version. The wait ends once that version has reached 7.37095.0 and is no older than the installed app. The install goes through mobile device management (MDM) with the app closed and the package unmodified. Together these make up the procedure for deploying the `.pkg` over an earlier install.